**Q: I'm new to all this. The customer support quickstart wants an Anthropic key, and I assume I get that from the Anthropic console website. Is that correct?**

That's correct. For the Claude Customer Support Agent quickstart in anthropics/claude-quickstarts, go to console.anthropic.com and either sign up or log in to your existing account. Click "Get API keys", copy the key, and paste it into the project's `.env.local` file, the configuration file in the root directory. It belongs on this line, replacing the placeholder value:

```
ANTHROPIC_API_KEY=your_anthropic_api_key
```

The AWS credentials that the app also needs come separately from the AWS Management Console.